Logging the `request-id` response header pays off when a nightly Compliance API job hits the same transcript error run after run, because that value belongs in the report to your Anthropic representative. Within a single run, a response that gives no `retry-after` header calls for exponential backoff, from 1 second doubling to at most 60 seconds. Both steps apply to the 429 from the local session messages endpoint whose `error.details.error_code` is `transcript_read_server_busy`.